**`async_tools={"type": "enabled"}` in a Python session request**

The argument `async_tools={"type": "enabled"}` gives a new Claude Managed Agents (beta) session async tools, so its agent can work and answer messages while tool calls run. It is accepted only when the session is created, and the choice stays fixed from then on.

```python
session = client.beta.sessions.create(
    agent=agent.id,
    environment_id=environment.id,
    async_tools={"type": "enabled"},
)
print(session.id, session.async_tools.type)  # sesn_01... enabled
```

Enabling it can add runtime and token costs. This Python SDK call sets no session budget. A budget that limits those costs has to travel in this same request, since none can be attached later.